Anthropic's watermark for text, present in what supported Claude models generate, can be described by what it lacks. It does not add tokens to a response. It does not insert hidden characters among the visible ones. It also carries no information about the developer making Claude API requests or about the organization that developer belongs to.